**anthropic-sdk-php REVIEW.md on validation, requests and unknown values**

`REVIEW.md` in the anthropics/anthropic-sdk-php repository names three kinds of code in the Anthropic SDK for PHP that reviewers report as "Important". The first is a client-side copy of validation that the API does. The second is code that validates, reorders, defaults or drops part of a request the caller built. The third is code that fails on an enum member, union variant or field that this version of the SDK does not know.